**Using the same Claude Code style in every project**

Picking a style with the `/output-style` command, the terminal `/config` menu, or the VS Code menu saves it at the local project level, in `.claude/settings.local.json`. Someone who wants one style as a starting point for all of their Claude Code projects needs a different file. One caveat applies: when a project's settings files name a style, they win over the cross-project value. The place for that default is the `outputStyle` field in `~/.claude/settings.json`:

```json
{
  "outputStyle": "Proactive"
}
```